**WebSearch only: the hosted research agent's tool list**

WebSearch is the sole tool given to the hosted version of the Claude Cookbook's Python Claude Agent SDK research agent (May 22, 2026), although the original agent has both WebSearch and Read. Read is removed deliberately. The server has no upload path, so the only files Read could reach are other sessions' transcripts and the container's own environment. A prompt-injected web result could walk the agent into leaking them.